The owner of a retailer's internal handbook has seen drafts come back with whole pages rewritten when one definition needed a tweak. She wants a fix she can review in minutes.

Anthropic's claude-for-legal repository includes a `policy-redraft` skill in its regulatory-legal plugin that produces a marked-up proposal to close a gap, meaning a place where a policy falls short of a rule. It calls for the smallest possible redline edit, in a fixed order of preference: strike a word before a sentence, a sentence before a paragraph, and a paragraph before a section. Claude is told to touch only the sections affected by the gap and not to restyle the whole policy. If adding a term to one definition closes the gap, the redraft she receives should change that definition and leave the surrounding text as it stands.